**Worked example: a linked rules file that Claude Code won't load**

Priya's project uses a link, `.claude/rules/shared.md`, that points to an instruction file kept in a folder beside the repository. Such memory files give Claude its instructions. Her interactive Claude Code session reports `Instruction file not loaded`, and she works through three reasons in turn.

*First attempt.* The parenthetical reads `it's read from outside your working directories, where reads are blocked`. The link sits in the project, but it resolves outside the working directories, and `permissions.blockReadsOutsideWorkingDirectories` is on. She moves the link's target into the project, repoints the link, and starts a new session.

*Second attempt.* Now the reason is `where it leads couldn't be worked out`. While repointing, she had aimed the link at itself. A loop like that, direct or through other links, is one cause of this reason. She could swap in a regular file, but she points the link at the real file and opens another new session.

*Third attempt.* The notice says `a Read deny rule covers it`. No rule mentions `.claude/rules/shared.md`, yet a `Read` deny rule counts if it matches either the written path or the place a link leads, and one covers the folder she chose for the target. She narrows the rule instead of removing it, starts a new session, and the file loads.

*Later.* Partway through a turn, as Claude works with files in a subdirectory, the same kind of lines appear in the conversation because that subdirectory's own memory file can't be loaded. They end with `and 3 more instruction files not loaded`, the line Claude Code adds when it withholds more files than it names.